# Four mistaken assumptions about per-message effort

Per-message effort is a Claude Messages API beta, enabled by `mid-conversation-output-config-2026-07-01`, that changes the effort level through an empty `system` message carrying `output_config.effort`. The following beliefs about it are wrong.

**"It exists only on the Claude API."** The beta is also available on Microsoft Foundry, Claude Platform on AWS, Amazon Bedrock, Amazon Bedrock (`bedrock-runtime`), and Claude Models on Google Cloud, whether Anthropic managed or Google managed. The set of models differs from one platform to another, so confirm the model on the platform in use.

**"Any version of a model family will accept it."** Support is tied to versions. The accepted models are Claude Haiku 5.5; Claude Sonnet 5.5 and 5.6; Claude Opus 5, 5.5 and 5.6; Claude Mythos 5.1 and 5.2; and Claude Fable 5.1 and 5.2. Claude Fable 5 is absent, and it responds with the 400 error `output_config.effort requires a model that supports per-turn effort; this model does not` (on Amazon Bedrock, `Extra inputs are not permitted`).

**"The change always lands one turn late."** A `system` message placed directly after a `user` turn with new input takes effect for Claude's reply to that turn. Waiting applies to other positions, where the level begins at the next `user` turn with new input.

**"An empty message is safe to rearrange."** Empty content does not make the message disposable. On models with preserved thinking, the thinking blocks after it become invalid if it is deleted, relocated or inserted at an earlier point in the conversation. The `prefix_mismatch_behavior` setting determines how the API treats those blocks.